The build of a recipe-planning bot fails on one line of its tool runner setup: TypeScript reports `compactionControl` as an unknown property. The project was just moved to version 1.0.0 of `@anthropic-ai/sdk`, which uses Claude API version `2026-10-21`.

The error is accurate. In that SDK version, the `compactionControl` option is not in the tool runner's parameters type, and the `@anthropic-ai/sdk/lib/tools/CompactionControl` module is gone, so any import of it has to be deleted too. Going back a few releases doesn't restore the behavior: the option stopped working in v0.129.0, where passing it threw an `AnthropicError`.

Long conversations are now summarized by server-side compaction, a beta feature that runs inside the API. Enable it with `betas: ["compact-2026-01-12"]` and a `compact_20260112` edit in `context_management`, with a trigger of at least 50,000 tokens.